**Q: `max_uses` works everywhere the advisor does, doesn't it? That was my takeaway from a demo.**

That holds for only one of the two APIs with advisor support. On Claude's Messages API, you give a request an advisor (a model that the executor consults mid-generation) by adding a tool of type `advisor_20260301` to `tools`, with the advisor model in that tool's `model` field. The feature is in beta and needs the `advisor-tool-2026-03-01` beta header. This tool definition is what takes `max_uses`, `max_tokens` and caching options.

Claude Managed Agents configures its advisor through an `advisor` setting in the agent's `multiagent` block, and that setting offers no `max_uses`, no `max_tokens` and no caching option.